A default model in a Claude Enterprise organization, once set or changed, replaces whichever model each member currently has selected in the model picker. From then on, new conversations in chat, Cowork, Claude Code, Claude for Office, Claude Design, and Claude Science begin on the chosen model. One limit applies: not every model is available in every product. Where the chosen model is missing from a product, that product uses Anthropic's recommendation as its default.